Two problems can interrupt automatic turn resumption with `betaAutoResumeMiddleware` in the Anthropic TypeScript SDK. In the first, a follow-up request that resumes the turn fails, and your call throws its error. In the second, the turn cannot be resumed at all, with a `max_tokens` value that is too small being one cause. Code that reads only `content` will miss the truncated block in that case, because the block is placed in `incomplete_content`.